Two million tokens sent to Claude Opus 4.8 as ordinary input cost $10, at $5 per million tokens. Storing the same two million tokens in the prompt cache costs more, and the duration decides how much more: $12.50 for five minutes or $20 for one hour. Those totals follow from the model's two prompt caching write rates, the 5m cache write at $6.25 / MTok and the 1h cache write at $10 / MTok.